Dx Winforms, the DevExpress plugin in the Claude marketplace, supplies skills for DevExpress WinForms. The listing names fourteen areas: Data Grid, Tree List, Pivot Grid, Property Grid, Charts, Scheduler, AI Chat, Data Editors, Loading Indicators, Layout Management, Ribbon and Bars, Accordion, Tab Control and MVVM Framework. DevExpress is the plugin's maker.